**Setting up SSH connections ahead of time**

To start an SSH remote session in Claude Desktop on third-party (3P), a user opens the environment picker in Code and picks an SSH host, or adds one by entering its address, port and an identity file. The Claude Code engine then runs on that host. Administrators who want connections configured in advance use the `sshConfigs` setting. SSH remote sessions work from Claude Desktop 1.40609.0 onward, once hosts have been allowed through `sshHostAllowlist`.